**Which credential a Claude Code cloud session runs on**

A local Claude Code session can authenticate with an API key supplied through `ANTHROPIC_API_KEY`, but that key does not carry over as the identity of a cloud session. Cloud sessions run under the claude.ai account you are logged in with. Claude Code reminds you of this distinction in error messages that name the local credential, with the sentence `Cloud sessions use your claude.ai login.`